# A conversation about whose Plugins API limit gets spent

Two engineers were building a dashboard on the Plugins API, which serves Claude Enterprise organizations. It reads plugin data by passing `organization_id`, and it also validates Git marketplaces before they are connected.

**Mara:** How many reads do we get?

**Theo:** 300 requests per minute for each organization. That covers every `GET` endpoint, and marketplace validation too.

**Mara:** So reading four organizations gives us four allowances?

**Theo:** No. A read that passes `organization_id` is charged to the organization where the key was created. If the key has no organization of its own, the parent organization pays.

**Mara:** Then I'll create one key per worker.

**Theo:** That changes nothing, because counting runs across all of an organization's keys. What helps is that these limits are separate from the organization's other Admin API limits.

**Mara:** Could we run 300 validations in a minute, at least?

**Theo:** Validation has an additional limit of 10 requests per minute, shared by both validation endpoints. Each call has to pass that limit and the read limit, and the server checks both before it reads the request body.

**Mara:** How does the dashboard see where it stands?

**Theo:** Responses include `anthropic-ratelimit-requests-*` headers for the limit that applies. On a validation call they normally show the 10-per-minute limit. On a `429` they show whichever limit refused the request, so a refused validation might report the read limit if our `GET` traffic used it up.

**Mara:** I'll put the reads and the validations behind one shared throttle, with a tighter one for validations.